**Which Granola plugin tools does Claude have for finding and reading meeting content?**

The tool list for the Granola plugin in the Claude Marketplace includes these for locating and reading meetings:

- `search_meetings`
- `search_transcripts`
- `get_meetings`
- `get_meeting_transcript`
- `get_agent_brief`
- `get_meeting_attachment`
- `query_granola_meetings`

The listing gives these names without describing parameters. Two of them, `search_transcripts` and `get_meeting_transcript`, are named for transcripts, and the listing says transcripts and full meeting history need a Granola Business or Enterprise plan. Claude also sees only the notes that the user can already access in Granola.